To save money, a greenhouse-planning app guesses how hard each gardener's question is and enables thinking only for the tough ones, such as crop rotation across six beds. The long chat history gets rewritten to the cache every time the guess flips.

On every Claude model, toggling thinking on or off between two Claude API requests invalidates the messages cache, the cached portion holding the conversation turns. Varying `output_config.effort` instead doesn't help, because an effort change behaves like a change to the thinking parameters. On models that render the thinking configuration ahead of tools and system, those two caches are lost as well.

The remedy is to pin thinking and effort per route: one fixed setting for the planning chat, never varied by request. If the chosen effort is the model's default, the developer can write it out explicitly. That is equivalent to omitting it, so it costs nothing in caching.